A product manager is filling out a launch checklist for a support tool built on Claude Fable 5.2. One row asks how long prompts and replies are kept, and she has penciled in "exactly one month, always."

The accurate entry comes from Anthropic's policy for Covered Models, the Claude models designated for additional safeguards because of their capabilities. Claude Fable 5.2 is one of them. By default, prompts and model completions are retained for at least 30 days and then automatically deleted.

Two exceptions apply: the data is not deleted on that schedule if it is subject to a safety investigation or if Anthropic is legally required to maintain it. Her checklist should therefore describe 30 days as a default minimum and name both exceptions. The Help Center article "Data retention practices for Covered Models" gives more detail.